RAINN (the Rape, Abuse & Incest National Network) deployed a full WhatsApp, text and phone crisis-support service for a university within one week. CTO William Bondurant said the university was expanding services for students affected by sexual violence on campus, but its timing shifted. When it gave the go-ahead, RAINN's principal engineers tasked Claude Code with building the connectors. "That velocity is not something I could have delivered otherwise," Bondurant said.